On Anthropic's 478-problem SWE-bench Pro coding subset, Claude Opus 5.5 and Claude Sonnet 5.5 were compared at their default effort levels, `medium` for Opus 5.5 and `high` for Sonnet 5.5. Effort is the Claude Platform setting that trades cost for intelligence. Opus 5.5 finished about 5 percentage points ahead in tasks solved, cost about twice as much, and did slightly more work per task. Each setting pools two runs, and the scores are not comparable to the public leaderboard.